**Decision guide: what bar-prep-questions settles before writing a multiple-choice question**

The bar-prep-questions skill, in the law-student plugin of Anthropic's claude-for-legal repository, directs Claude's choices in MBE mode, named for the Multistate Bar Examination.

**Is the exam format known?** Claude reads `~/.claude/plugins/config/claude-for-legal/law-student/CLAUDE.md` for bar jurisdiction, exam format (NextGen, traditional UBE or state-specific), weak subjects and prep course. If the format is absent, the exam-type gate runs and Claude asks before continuing. If a jurisdiction is present, questions are labeled by governing rule body, with divergences flagged explicitly.

**Is the student sitting the NextGen Bar Exam?** If so, Claude writes NextGen-style questions in place of classic MBE questions and says so. These integrate foundational concepts across subjects, and some are shorter scenarios with selected-response answers. The student's NCBE-listed subject outline defines the subject universe, and the released NextGen sample questions on the NCBE site are the current authoritative format.

**Which subject?** Weak subjects get extra weight, provided the student's exam actually tests them. In the skill's example, a profile listing Evidence and Civ Pro as weak gets 60% of its questions from that pair.

**How hard?** The target is bar level, which the skill places below law school issue-spotter difficulty, because bar questions turn on knowing the black-letter rule and applying it cleanly.

**How sure is the rule?**
- Confident: the rule is black-letter, so the question is written normally.
- Uncertain: the rule differs across jurisdictions, is a minority rule, or may not be exactly right. Claude flags it inline with `[UNCERTAIN: specific reason]` and tells the student to verify against prep course materials before relying on it.
- Don't know: Claude invents no question, says it has no reliable rule for the area, and tells the student to skip it or use their prep course.